Celine owns a bicycle repair shop, and a particular address on her website is already showing up in Claude's answers. She wants that specific link blocked and wonders how Anthropic would know that the page is hers.

For a URL that already appears in Claude outputs, the owner submits a request to Anthropic by email, using the address given in the Claude Help Center. This route applies to all content types. The request must include information proving ownership of the URL, which can be any of these: an ICANN registration, a WHOIS lookup result, a domain registration payment receipt, an SSL certificate, or use of a domain-specific email address. Celine still has the receipt from paying for her domain registration, so she can include that. She could also prove ownership by using an email address at her shop's own domain.